Sofia runs operations at a travel agency, where an agent rebooks dozens of trips in one sitting. She needs to free up room in the conversation without the agent forgetting which trips are done.

LLM-based compaction addresses this, as Anthropic describes in its May 13, 2026 article "Best practices for computer and browser use with Claude." Rather than silently dropping old images, the full conversation is summarized before it is discarded. The summary preserves what happened, what the user asked for, what has been completed, and where to resume. A few recent screenshots are kept alongside the summary so the computer use agent can still see what it is currently looking at. Sofia's agent then continues from the summary and those screenshots instead of the full history.